**Planning note: token thresholds in an application that mixes Claude models**

Consider a pipeline in which a Haiku model triages incoming documents and hands the hard ones to a Claude 4.7 or later model. The pipeline decides how to split or route a document by its length in tokens, the units that a model's tokenizer cuts text into.

While triage runs on Claude Haiku 4.5, the two stages use different tokenizers. Every model on the newer tokenizer turns a given input text into about 30 percent more tokens than Claude Haiku 4.5 does, with the exact gap set by the text itself. That group consists of Claude 4.7 and later models and Claude Haiku 5.5.

Moving triage to Claude Haiku 5.5 puts it on the same newer tokenizer as the Claude 4.7 or later model downstream. The larger counts seen after the move are therefore not peculiar to Claude Haiku 5.5. They are the ordinary output of that tokenizer, which a team already running Claude 4.7 or later has been working with.

The numbers to distrust are the ones recorded on Claude Haiku 4.5. List them before the switch:

- routing thresholds expressed in tokens
- the recorded size of the triage prompt
- the triage stage's `max_tokens` value, which limits output
- per-document cost estimates

None of the Claude Haiku 4.5 counts transfer. Recount the prompts on Claude Haiku 5.5, reconsider `max_tokens`, and redo the cost estimates. Multiplying the old values by 1.3 gives a rough preview only, because invoices, emails and source code in the same pipeline may each grow by a different proportion.